**A colleague told me "Sign in with Claude" is generally available and its parameters are locked in. True?**

That's mistaken. Signing in with Claude is a Beta Service, meaning prerelease software. Its endpoints, parameters, and behavior can all change during the beta, and it might not be suitable for production use. Plan for the possibility that your integration will need updates.

As for the legal side, the service is provided under your agreement with Anthropic, such as the Commercial Terms of Service (`https://www.anthropic.com/legal/commercial-terms`), together with the Service Specific Terms (`https://www.anthropic.com/legal/service-specific-terms`). The Commercial Terms of Service are one example of such an agreement, so check which agreement your organization has.